The documentation for a robotics company's firmware is now frozen, and its maintainer wants Claude, in the team's Slack channel, to keep reading that codebase but lose the ability to change it.

He uses Update Bundle Repositories, a Claude Tag endpoint of the beta Organization API. A Bundle, attached to Slack channels or workspaces, keeps two lists of GitHub repositories: one with write access, one read-only.

```
POST /v1/organizations/claude_tag/bundles/{bundle_id}/repositories
```

Each list he sends replaces the stored one. A list left out is unchanged, and null or an empty list clears it. Moving a repository from one list to the other requires sending both, so his request carries the write list without the frozen repository and the read-only list with it. Any entry that a list does not already hold must be available to the organization.